**Speaker notes: quarterly review of in-house Claude skills and connectors**

*Slide 1: what changed in the measurement.* Our numbers come from the Claude Enterprise Analytics API. On November 20, 2026, it adopted a new definition of a session for chats in Chat and Cowork unified: a session began when Claude first managed, on a given UTC day, to run a Bash command or to create or edit a file in the chat, and it finished with that day. The change reached chats gradually.

*Slide 2: where skill use shows up.* In List User Activity, `chat_cowork_unified_metrics` has a `chat` object and a `sessions` object. Skill and plugin use went to `sessions` whether or not a session started that day. Tool actions and file edits went to `sessions` during the session, so `action_count` and `file_edit_count` could move up or down.

*Slide 3: why our own skills may look less popular.* For chats the change reached, the API lacked the names of some skills not made by Anthropic, and ours fall in that category. The sum of `distinct_skills_used_count` over both objects could therefore drop. Get Skill Usage could report a smaller `estimated_overage_spend`, and `attributed_list_price` could be smaller or `null`. Tell the audience that a dip here does not prove lower use.

*Slide 4: connectors.* The same November 20 announcement warned that Get Connector Usage could leave some users of those chats out of `individual_auth_distinct_user_count` and `managed_auth_distinct_user_count`. A fix went live by November 23 for data from November 19, 2026 (UTC) onward, so figures pulled earlier for those days could change. Other counts from the connector, skill, and plugin usage endpoints could run higher or lower.